An administrator approving a connection for an entire organization is expressed, in a Claude Platform OAuth (beta) pushed authorization request (PAR), as `connection_type=organization_shared`. Routing the connection's requests to whoever owns the OAuth app is expressed as `connection_auth_target=platform`. The request also has to say which customer it concerns. For that, the app owner picks a user profile from its own organization that represents the customer, making sure the profile isn't archived, and passes the profile's ID as `user_profile_id`.